**Commit message: remove the global "no thinking" switch**

*Summary:* Delete the `disable_reasoning` flag from our shared Claude config and document what replaces it.

*Background.* Thinking is the Claude Platform feature in which Claude reasons through a problem before answering. Our flag assumed that one switch could turn it off everywhere. It can't, for a different reason on each product we use.

*Managed Agents.* Thinking is always on there. Managed Agents sets the thinking configuration on its own, and an agent definition has no `thinking` field to write into. This commit removes the code that tried to copy the flag into agent definitions.

*Messages API.* Thinking is on by default. The off setting is:

```text
thinking: {"type": "disabled"}
```

It works only on models that accept that value, so a global flag was the wrong shape. Callers now set `thinking` per model. The same per-model setting covers the opposite case: where thinking is off by default, setting `thinking` is what turns it on.

*Why most callers now set nothing.* The flag was added because the order-status widget seemed slow to finish its replies. That widget shows only answers, and nobody has complained about their quality or their cost. Under those conditions the default is the right choice: Claude thinks when a request calls for it, and the response leaves the thinking text out. The widget's real wish was the same response written sooner, which is the purpose of fast mode, so a follow-up ticket tracks evaluating that feature.